# After the install: keeping a Claude Enterprise MCP tunnel in shape

An MCP tunnel in Claude Enterprise makes a private Model Context Protocol (MCP) server usable from claude.ai as a custom connector. The tunnel stack, a few containers running in your network, includes a component named `setup`. It creates the proxy's server certificate and the certificate authority (CA) that signs it, adds the CA to the tunnel with a setup token, and renews the certificate on scheduled runs. Later work on an install falls into three named categories.

**Migration** means moving an install forward. One form is upgrading the stack to another release. The other is leaving the claude.ai research preview, which applies to a tunnel whose page shows a **Beta** badge or **Beta token**, or has no **Connect tokens** section.

**Setup repairs** are two operations: running setup a second time, and revoking a CA that is not in use.

**Correcting a domain or ID** handles a narrower mistake. Setup stores these values, and when a stored domain or ID turns out to be wrong, that value can be corrected.

Keeping the categories apart helps an operator name the job. Wanting a newer release is a migration. A leftover CA that nothing uses calls for a repair. A mistyped tunnel domain needs a correction.

One dependency belongs in the same operations plan. The `setup` component does its certificate work through the tunnel certificate API, and that API is in beta. The exception is an install that uses the organization's own certificates, where `setup` does not rely on it.